A help desk technician, Aisha, gets a worried ticket from an editor: since the switch of Claude Desktop from the company's cloud provider to Claude Enterprise, her sessions no longer show the manuscripts folder. Aisha notices that the folder was missing from the approved list, adds it, and expects everything to reappear. Nothing does.

The list is the `allowedWorkspaceFolders` key, which limits the folders that the migration to Claude Enterprise brings. Aisha can reassure the editor that no manuscript was lost, because the files stay where they were on the computer. Only the connection between the session and the folder is gone.

Editing the list afterward, or removing it entirely, doesn't restore folders that the migration left out. The editor has to attach the folder again herself. For computers that haven't migrated yet, correcting the list before the configuration change avoids this repair.